**Q: A colleague says the inventory-planner skill in Anthropic's small-business plugin orders for more than 60 days because it adds the supplier's lead time on top. Is that right?**

Yes. The reorder target covers 60 days of selling plus the lead time, multiplied by `sizing_velocity`, the 28-day daily sales rate:

```
target    = (60 + lead_time_days) × sizing_velocity
```

The skill's reasoning is that stock has to last from the day it lands until the next order lands. Sizing a flat 60 days would leave the business short by the length of the lead time, and it would do so on every single cycle. In the skill's worked example, a filter with a 3-day lead time selling 4.1 units a day gets a target of 63 days × 4.1, or 258 units.